**When free-form reasoning should surround Claude's JSON**

Sometimes a developer wants Claude to reason in ordinary prose around a JSON object, and sometimes the prompt is the only thing available to change. In both situations, prompting techniques for JSON, such as tag wrapping, stop sequences and string extraction, still earn their place even though structured outputs exist. Where the requirement is JSON guaranteed to fit a schema, the tool on current Claude models is structured outputs, set with `output_config.format`. Prefilling an assistant message is not among the prompting options on current models, which return a 400 for it.